**What it takes to run the flow end to end**

To rehearse billing a customer, a developer needs something to approve, an organization to charge and someone to give the approval. The thing to approve is an OAuth app configured with client authentication, a default workspace and an operator service account, the identity behind the back end's requests. The organization to charge is the test customer, a second Claude organization that the developer owns. The approver is the test user, who acts for that organization. Together these are the starting requirements for Linked billing, in beta on the Claude API.